**`structuredContent` in an MCP tool result**

`structuredContent` is an optional field in the result of a Model Context Protocol (MCP) `tools/call` request. It holds structured content, which is a JSON value returned by the tool. Under protocol version 2026-07-28, tools are not obliged to provide it. A weather tool such as `weather_current` can return only text in its `content` array, the list of content objects in the result, and include no `structuredContent` at all.